**Q: I only know the `experimental-ext-triggers-events` repo. Is that where all the MCP Tasks and Events work lives?**

It is one of three. The Model Context Protocol (MCP) Tasks and Events Working Group lists these GitHub repositories:

- `modelcontextprotocol/ext-tasks` is the repository for the Tasks extension, specified in SEP-2663.
- `modelcontextprotocol/ext-events` is the repository for the Events extension, specified in SEP-3415.
- `modelcontextprotocol/experimental-ext-triggers-events` is the incubation repository.

The one you know is the incubation repository, and each extension has a dedicated repository of its own. For Tasks, MCP's durable asynchronous execution, look in `ext-tasks`. For the Events extension, look in `ext-events`.